**Q: Every job gets a new subject: `build-runner/4812`, `build-runner/4813`, and so on. How can one Workload Identity Federation rule on Claude Platform cover them all?**

Use the `subject_prefix` matcher in the rule's `match` block and end its value with `*`:

```json
{
  "match": {
    "subject_prefix": "build-runner/*"
  }
}
```

The trailing `*` turns on prefix matching, so the JWT `sub` claim must start with the characters before it, here `build-runner/`. Despite the field's name, leaving off the asterisk gives an exact match: `build-runner/` would accept only a `sub` equal to that string. Both forms are case-sensitive, so `Build-Runner/4812` wouldn't match.